**How do we let a host app add its own restrictions to Claude Code sessions when we already deploy admin policy?**

Set `parentSettingsBehavior` to `"merge"` in your managed settings:

```json
{
  "parentSettingsBehavior": "merge"
}
```

Claude Code then applies the settings supplied by the embedding host beneath the admin tier, passing them through a filter that keeps restrictive keys. This fits a host that has to hand its own restrictions to the sessions it launches, for example Claude Desktop delivering a gateway's egress allowlist.

Be aware that the filter lets through more than restrictions. The host's permission allow rules and sandbox allowlists also pass unless you set the `allowManaged*Only` locks. If you don't want a host contributing those entries, set the locks along with `"merge"`.